Prefilling with `{` means supplying an opening curly brace as the start of Claude's response. According to the evaluation output in the Claude Cookbook's "Retrieval augmented generation" guide (July 2, 2024, written for Claude 3-era models), this makes Claude skip its preamble or explanation and output JSON directly. The result is more concise and easier for programs to parse.